At every lab meeting, structural biology technician Luis explains his protocol with a slide of numbered text, and the new rotation students stare blankly. He will present the same process on a conference poster soon and wants each step shown visually.

Claude's BioRender connector fits both occasions. For conference presentations, posters and internal lab meetings, a user describes an experimental workflow or its steps and receives icon and template recommendations. Once Luis has connected his active BioRender account, he can ask:

```
I need to explain the experimental workflow for protein crystallization during a presentation. Can you find templates showing the process, including protein expression and purification, protein crystallization, and X-ray diffraction?
```

The prompt states the setting and lists the stages in order. These searches are free on all BioRender plans, whereas having a figure drafted counts toward his BioRender AI usage.